**One bad rate doesn't discard the whole pricing table**

Suppose an administrator deploys custom rates for three models in Claude Code and one row holds an unreadable value. Claude Code removes only the row with that value and continues to use the other two. An unreadable scaling factor gets the same treatment: it is discarded while the valid rows remain. This is how the managed `modelPricing` key, which needs v2.1.242 or later, handles an unparseable `overrides` row or `multiplier`.